An engineering lead asked to evaluate the Claude API for enterprise use will not find a trial to enable on their own, because the API offers no self-serve trial and no free tier. The way to pursue one is a conversation: enterprise evaluators can inquire about a trial with Anthropic's sales team through claude.com/contact-sales.